Mariana runs a three-person market research consultancy. Her Python research agent works on her laptop, and two colleagues want it next week. She expects clients to want it later, and she worries that each move to a bigger host will mean rewriting the agent.

The Claude Cookbook notebook "Hosting your agent", published May 22, 2026, addresses this worry for agents built on the Claude Agent SDK. It deploys one research agent through three tiers: Docker, then Modal, then Kubernetes. The agent code, the container image and the HTTP interface are identical at every tier, and only the operational machinery around the container differs. Mariana can package her agent once behind a stable interface, start on Docker, and treat each later host as a deployment decision. The notebook's hosting layer adds only a thin HTTP server and a Dockerfile to the existing agent.